**Q: Was the advisor tool new in Anthropic PHP SDK 0.41.0? What else shipped in that release?**

It wasn't the advisor tool's first appearance. The Anthropic PHP SDK first added a beta advisor tool in version 0.13.0 on 2026-04-09. Version 0.41.0, released on 2026-08-06, listed advisor tool support again as part of a group of four additions:

- session budgets
- the advisor tool
- pinned inference location
- skills auto-loading from GitHub

Watch the unit when you set a Managed Agents budget: its amount is in cents, so `"500"` means $5. The 0.41.0 release also added the `mid-conversation-tool-changes-2026-07-01` beta.